One tool sometimes needs different treatment from the rest of the built-in toolset, `agent_toolset_20260401`. Claude Managed Agents (beta) applies a toolset-wide baseline, `default_config`, and lets a per-tool setting win over it. That setting can turn the tool on or off with `enabled` or assign a `permission_policy`. It finds its tool through `name`, and may repeat that value in an optional `type`. Such a setting is an entry in the `configs` array, like the one enabling `grep` here:

```json
{
  "type": "agent_toolset_20260401",
  "default_config": { "enabled": false },
  "configs": [{ "name": "grep", "enabled": true }]
}
```